On Claude Mythos 5, adaptive thinking is always on, which means that the model itself decides how much to think. The developer's control over this is the effort parameter, which steers the amount of thinking. Its default on the Claude API is `high` for Claude Mythos 5. That default is model-specific: Claude Opus 5.6, for instance, defaults to `medium`. Only verified organizations can call Claude Mythos 5.